**Q: `unassignAPhoneNumCallQueue` removes a single number from a Zoom Phone call queue, judging by the name. Correct?**

No, that operation unassigns all phone numbers from the queue. The Phone API reference in the partner-built Zoom plugin of Anthropic's knowledge-work-plugins repository lists three Zoom Phone API operations for a call queue's numbers:

```
POST   /phone/call_queues/{callQueueId}/phone_numbers
DELETE /phone/call_queues/{callQueueId}/phone_numbers
DELETE /phone/call_queues/{callQueueId}/phone_numbers/{phoneNumberId}
```

The POST, `assignPhoneToCallQueue`, assigns numbers to the queue. The DELETE on the same path is `unassignAPhoneNumCallQueue`, summarized as "Unassign all phone numbers". The DELETE that includes `phoneNumberId` is `unAssignPhoneNumCallQueue`, and it is the one that unassigns a single number.